A volunteer coder at a food bank is building an app for the drivers who deliver parcels. It needs a styled map with pins that open small information boxes, a search field that suggests places as people type, a route through several homes with directions at each turn, and a form for entering addresses. She wants detailed guidance for each piece.

The Amazon Location Service plugin, found in the Claude plugin marketplace, bundles implementation guides on four topics that match her plan:

- Dynamic map rendering, with style customization, markers and popups
- Text and nearby search with autocomplete
- Multi-stop route calculation with turn-by-turn navigation
- Address input workflows

She works with the plugin by asking Claude for the feature she needs. For the search field, a prompt from the plugin's listing fits: "Implement a places search autocomplete with Amazon Location Service".